**Aren't hooks in the Claude Agent SDK just another kind of tool that the model can decide to call?**

No. The two differ in who calls them, when, and whether the model is aware of them.

Tools are called by the model in the middle of a turn. The model knows about them, and in the Python SDK the description passed to the `@tool` decorator guides its decision to use one.

Hooks are called by the SDK itself on lifecycle events such as `UserPromptSubmit`, `PreToolUse`, `PostToolUse` and `Stop`. They are invisible to the model.

Write a tool for a capability that the model should choose to use. Write a hook for code tied to an event, such as validating inputs before a tool runs or collecting metrics when a turn completes.